**I'm brand new to Zoom's contact center SDK on Android and I keep getting lost in class names. Is there a short list of the main ones somewhere?**

Yes. The Zoom plugin for Claude, in the `partner-built` folder of anthropics/knowledge-work-plugins, has an Android reference map: a short index of names in the Zoom Contact Center Android SDK. Under "Core Types" it lists seven:

- `ZoomCCInterface`
- `ZoomCCItem`
- `ZoomCCContext`
- `ZoomCCService`
- `ZoomCCChatService`
- `ZoomCCVideoService`
- `ZoomCCScheduledCallbackService`

All seven begin with `ZoomCC`, and the last four end in `Service`. The map keeps listeners and enums under separate headings, so `ZoomCCChatListener` and `ClientEvent` do not appear among the core types.